A contractor inherits an online shop's codebase and finds that it still reports to Honeycomb through older instrumentation that has reached the end of its life. The client asks her to move it to something current.

That older instrumentation is Honeycomb Beelines, which the Honeycomb plugin's listing marks as End of Life. The plugin, found in the Claude plugin marketplace, includes a skill called `beeline-migration` whose subject is migrating from Beelines to OpenTelemetry, often shortened to OTel.

The skill lists trigger phrases, the wordings of a request that it is meant to respond to. They include "migrate from Beelines", "migrate to OTel", "replace Beelines" and "upgrade from Beeline to OpenTelemetry". With the plugin added, she can word her request to Claude in one of those ways, for instance asking it to replace Beelines in the shop's code.